A bug in a ski resort app team's metrics script went unnoticed all winter: it saved lines added by Claude Code but dropped lines removed. The developer who found it assumes those months can't be repaired.

They can be fetched again. The Claude Code Analytics API retains historical Claude Code data and keeps it accessible, with no specified deletion period. Fix the script to store `lines_of_code.removed` from `core_metrics`, then re-request each affected date:

```
https://api.anthropic.com/v1/organizations/usage_report/claude_code?starting_at=2025-09-08&limit=1000
```

`starting_at` returns a single UTC day, so loop over the dates one at a time. Whenever `has_more` is `true`, send the `next_page` value as the `page` parameter until `has_more` is `false`. Calls are free. The rebuilt history covers Claude Code usage on the Claude API only, not sessions signed in with a Claude subscription plan.